**How a redesigned Claude project is structured**

The redesigned Claude projects that Anthropic released in beta in Claude Code on September 17, 2026 divide labor between two roles. *Threads* do the work, and a *coordinator* directs them. A user can monitor and guide overall progress in the main project chat, or open an individual thread to examine and steer its details. Anthropic suggests briefing Claude in the project the way one would brief a chief of staff; Claude then routes the work to new threads or to ones that already exist.

Underneath, each thread is a Claude Code cloud session with its own branch and its own copy of the repository. The coordinator keeps the work organized, but overlap remains possible. When threads work on the same code, the overlap is resolved as a merge conflict, just as in any other pull request.

Delegation can go a level deeper. A thread that receives a large assignment can split it into pieces using subagents, loops and workflows when needed, so that the assignment finishes faster.

This structure has a consequence for usage. A project can run several threads at once, and each of them is a full Claude Code session, so projects can reach usage limits faster. Users can check usage for a specific project. They can also select the model and effort levels, and that choice covers the coordinator chat as well as the worker threads.